# How to give Claude a typed tool in Rust

With the Anthropic Rust SDK (beta), the input of a tool, meaning a function that Claude can ask your program to run, can be described by a Rust type. You don't write the JSON schema by hand.

**1. Install the crates.** This command also turns on the SDK's `schemars` Cargo feature:

```bash
cargo add anthropic schemars serde --features anthropic/schemars,serde/derive
```

**2. Declare the input and attach the tool.** Derive `serde::Deserialize` and `schemars::JsonSchema`. The `schemars` crate generates the schema from the struct and from its doc comments.

```rust
#[derive(serde::Deserialize, schemars::JsonSchema)]
struct GetWeather {
    /// The city to look up
    city: String,
}

let tool = Tool::for_type::<GetWeather>("get_weather").description("Get the weather in a city");
let mut params = MessageCreateParams::builder()
    .model(Model::ClaudeOpus5_6)
    .max_tokens(1024)
    .add_tool(tool)
    .messages([MessageParam::user("What's the weather in Paris?")])
    .build();
let mut reply = client.messages().create(&params).await?;
```

**3. Answer calls until Claude finishes.**

```rust
while reply.stop_reason == Some(StopReason::ToolUse) {
    let results = reply
        .tool_uses()
        .map(|call| {
            let GetWeather { city } = call.parse_input()?;
            Ok(call.result(format!("It's sunny in {city}")))
        })
        .collect::<anthropic::Result<Vec<_>>>()?;
    params = params
        .add_message(reply)
        .add_message(MessageParam::user(results));
    reply = client.messages().create(&params).await?;
}
println!("{}", reply.text());
```

Here `tool_uses()` walks through the calls in the reply, `parse_input()` converts each call's input into `GetWeather`, and `result()` builds the answer to that call. All results from one reply go into a single `Vec`. The reply and then a user message holding those results are appended to `params`, and the request is sent again.